**Beginner question: most of my Claude requests share the same settings, but a couple need a different timeout or retry count. Must I build a second client in Python?**

One client will do. In the Anthropic Python SDK, values passed to `Anthropic(...)` become the default for all requests, and `client.with_options(...)` overrides them per request.

```python
from anthropic import Anthropic

client = Anthropic(timeout=20.0, max_retries=0)  # defaults for all requests

client.with_options(timeout=5.0).messages.create(
    max_tokens=1024,
    messages=[{"role": "user", "content": "Say hi."}],
    model="claude-opus-5-6",
)

client.with_options(max_retries=5).messages.create(
    max_tokens=1024,
    messages=[{"role": "user", "content": "Summarize this week."}],
    model="claude-opus-5-6",
)
```

The first call gets a 5-second timeout in place of 20 seconds, and the second is allowed five retries in place of none. If you configure nothing, `max_retries` is 2 and non-streaming requests time out after 10 minutes.